`mode: "mask"` is an option for sandbox credential files that Claude Code 2.1.221 added on Linux and WSL. With it, sandboxed commands read a sentinel copy, a stand-in for the real content, and the sandbox proxy substitutes the real value on egress. The sentinel can cover the whole file or just the spans captured by an `extract` regex. On macOS, file masking falls back to `deny`.

```
mode: "mask"
```